**Reference training inside `transfer_labels`**

The `transfer_labels` function in the scvi-tools label transfer reference (bio-research plugin, Anthropic's knowledge-work-plugins repository) trains the reference model in two stages. An scVI model with `n_latent=30` trains first, with `max_epochs=200`. A scANVI model is then built from it, using the reference's cell type column as labels and "Unknown" as the unlabeled category, and trains for at most 50 epochs.

```python
scvi.model.SCVI.setup_anndata(adata_ref, layer="counts", batch_key=batch_key)
scvi_ref = scvi.model.SCVI(adata_ref, n_latent=30)
scvi_ref.train(max_epochs=200)

scanvi_ref = scvi.model.SCANVI.from_scvi_model(
    scvi_ref,
    labels_key=cell_type_key,
    unlabeled_category="Unknown"
)
scanvi_ref.train(max_epochs=50)
```